The binder-gauntlet skill, in Anthropic's anthropics/life-sciences repository, applies pass/fail judgements to designed binders only where the literature gives a threshold. According to the skill, no validated computational developability gauntlet exists for miniproteins, and antibody rules such as TAP do not transfer to them. Where a threshold is lacking, the instruction is to show the descriptors, compare them to reference proteins if any are available, and not invent cut-offs.